**Why enterprise AI pilots fail to reach production**

Teams that want to link Claude to Salesforce for customer data, ServiceNow for IT tickets or Workday for employee information often get stuck after the proof-of-concept. Context windows are overwhelmed when many application-specific integrations pile up, open source connectors fall short of security requirements, and opening corporate data to users risks exposed credentials or compliance trouble. This diagnosis comes from Anthropic's customer case study on Workato, where it frames the problem that Workato set out to address.